**The `Compaction` param and the Go tool runner's `Params`**

`Compaction` is the field of `BetaMessageNewParams` that makes a request return a single `compaction` block summarizing the conversation (beta `compact-2026-09-04`). It can't be set in the `Params` of the Anthropic Go SDK's tool runner, because every request in the loop would then compact again. If it is set anyway, the next `NextMessage()` or `NextStreaming()` call clears it and returns an error. A tool runner is compacted through a method instead:

```go
runner.CompactBeforeNextTurn(anthropic.BetaCompactionConfigUnionParam{})
```